# Worked example: one task across several conversations with Taskaid

This example follows a person who has connected Taskaid, a personal task and day-planning workspace from the Claude marketplace, to Claude.

**Monday, first chat.** While discussing a team offsite, the person mentions that a venue still needs booking. With Taskaid connected, Claude can capture tasks as they surface in conversation, so the person asks it to create a task called "Book offsite venue", schedule it for Wednesday and set a reminder.

**Tuesday, a different assistant.** The person talks through venue options with another assistant that is also connected to Taskaid. Because one Taskaid workspace is shared by every assistant the person connects, the task created on Monday is already there.

**Wednesday, a new chat with Claude.** The person asks what is due. Claude can search tasks by state, by list, by text or by day, so a search for Wednesday finds the venue task, and Claude can then read it in full, note included. The person reports that two venues have replied, and Claude adds a dated comment to the task. When the person points out that the comment named the wrong venue, Claude corrects it, since the connector lets Claude fix comments that it wrote itself.

**Thursday.** The booking is confirmed. Claude edits the task's note, moves the task to another list and marks it done. Renaming a task and starring it are among the other updates available. Claude can also revise the day's plan so that it reflects the finished work.